**Q: About to ship turn-scoped system messages on the Claude API. What gotchas should code review catch?**

A turn-scoped message is a mid-conversation `role: "system"` message with `"clear_at": "next_user_message"`, available under beta `mid-conversation-system-clear-at-2026-08-21`. Reviewers should check three details. First, its content is `text` only. Second, it takes no `cache_control` marker, so the cache breakpoint belongs on the user turn before it. Third, "next user message" includes one that holds nothing but `tool_result` blocks, so in an agent loop the reminder is cleared as soon as the next tool results go in. Also confirm that cleared copies stay in the transcript, because models with preserved thinking, such as Claude Fable 5.2, check `thinking` blocks against them. On Sonnet 5.5, avoid a reminder after every tool result.